**Troubleshooting Claude Code cloud scheduled tasks: branches and timing**

These entries cover cloud scheduled tasks, the saved prompts (formerly called routines) that Claude Code runs on Anthropic's infrastructure. The feature is a research preview, so its behavior may change.

**The changes landed on a `claude/` branch.**
That is the default. A run begins with a fresh clone of the repository's default branch and pushes to a `claude/` branch. To use a different branch, name it in the task's prompt.

**A run triggered by a pull request did not start from the default branch.**
When a GitHub pull request event triggers the run, the pull request's repository starts from the pull request's head commit instead.

**A run triggered by a pull request did not start from the head commit.**
Check the order of repositories in the task. The head-commit start applies only as long as the pull request's repository is the first repository in the scheduled task.

**A run pushed to a branch that has a protection rule.**
Branch protection rules and rulesets on GitHub are the way to control where a run can push. GitHub evaluates them against the GitHub access you connected. If that access is allowed to bypass a rule, the rule will not stop the push, so check whether the connected access can bypass it.

**The task cannot be set to recur every ten minutes.**
A recurring schedule runs at most hourly, and a cloud scheduled task is not the tool for a more frequent schedule.

**The task should start on demand rather than at a fixed time.**
A cron schedule is only one of the available triggers. Your own code can start the task with an HTTP POST to its API endpoint, and a GitHub event such as a new pull request can start it as well.